**A service account I archived last week has vanished from the list. Was it deleted, and what's the biggest page I can request while I look for it?**

Archiving is a soft delete, and the account is only hidden. The Claude Admin API list endpoints for Workload Identity Federation (WIF) service accounts, federation issuers and federation rules leave out archived resources by default. Add `include_archived=true` to bring them back into the results.

Page size is set with `limit`, which accepts 1 to 100 and defaults to 20. To move on, copy `next_page` from the response into the `page` query parameter of the next request:

```
?limit=100&include_archived=true&page=<next_page value>
```